**After rolling out a custom `ssh.exe`, users get "Ask your IT team to fix the configured SSH program". I'm the IT team. Where do I start?**

That Claude Desktop card appears on Windows when `sshTransport` is `system-openssh` and the OpenSSH client named in `sshClientPath` doesn't meet one of the app's conditions. For a client that isn't Microsoft's, those cover its folder, its version (OpenSSH 8.5 or later), and where both settings come from.

On the card, select **View details** and read the line that starts with `Claude needs:`. If that line is missing, or it names only Microsoft's OpenSSH, open `ssh.log` in Claude Desktop's logs directory instead.